`RefusalFallbackMiddleware` is installed through the client's `requestOptions` in the Anthropic PHP SDK, under the `middleware` key. Its constructor takes an array naming the fallback model. Once set, it retries refused `->beta->messages` calls for providers that lack server-side fallbacks. The model must be written with that provider's own ID; `claude-opus-4-8` appears here as the pattern. The client receives this argument:

```php
requestOptions: ['middleware' => [new RefusalFallbackMiddleware([['model' => 'claude-opus-4-8']])]]
```